A logistics developer's conversion function understands exactly three categories: length, temperature and weight. His current fix is a long sentence in the prompt listing the permitted words.

In the TypeScript Claude Agent SDK, that restriction belongs in the custom tool's input schema. A custom tool is a function Claude can call, defined with `tool()`, and its arguments are declared with Zod. `z.enum()` constrains a parameter to a fixed set of values. Open-ended fields use `z.string()` or `z.number()`. Calling `.describe()` on any field attaches a description that Claude sees.

```typescript
{
  unit_type: z.enum(["length", "temperature", "weight"]).describe("Category of unit"),
  from_unit: z.string().describe("Unit to convert from, e.g. kilometers, fahrenheit, pounds"),
  to_unit: z.string().describe("Unit to convert to"),
  value: z.number().describe("Value to convert")
}
```

He passes this object as the third argument to `tool()`. In Python the simple dict schema has no enum support, so a full JSON Schema dict is required there.